**Skills missing when Claude Code goes through a proxy or gateway**

Suppose developers on Amazon Bedrock have `ANTHROPIC_BEDROCK_BASE_URL` aimed at a proxy or an LLM gateway, or a comparable variable does the same on another cloud provider. Skills from their Model Context Protocol (MCP) servers remain off in Claude Code. Routing through a Claude apps gateway has the same result. The fix is a connection to the cloud provider's endpoint itself, which is the endpoint requirement for MCP skills on cloud providers.